**Q: Just checking my understanding before we choose: with Zoom's Meeting SDK we start from Zoom's interface, and with the Video SDK we design the whole interface ourselves?**

That is correct. The Zoom plugin's `build-zoom-meeting-sdk-app` skill draws exactly this contrast. The Zoom Meeting SDK uses Zoom's own UI as the base, and your customization goes on top of it. With the Zoom Video SDK, the developer builds the UI from scratch. On the web, the Meeting SDK delivers Zoom's UI in two forms, a full-page one called Client View and a customizable one called Component View that sits in a div.